**Q: Picked the quick setup for corporate-legal. How do I go back and do it properly, or fix just one piece?**

Anthropic's corporate-legal plugin gives you a command for each case. To do the whole cold-start interview, which is the plugin's setup conversation, run this at any time:

```
/corporate-legal:cold-start-interview --full
```

To redo a single part without repeating the rest, run:

```
/corporate-legal:cold-start-interview --redo <section>
```

Replace `<section>` with the part you want to redo. The cold-start-interview skill has Claude mention both commands in its closing message after a quick start, since that path leaves everything beyond role, practice setting, integrations and active modules marked `[DEFAULT]`.